**Fewer long silences at no measurable extra cost**

On coding tasks run with Claude Opus 5.5, Anthropic's testing saw the proportion of tasks containing a long silent stretch drop by about half, with no measurable change in cost. The technique behind this result counts tool-calling steps that show the user nothing and then asks Claude for an update. That request is the progress reminder, sent on the Claude API as a turn-scoped system message (an instruction that ends at the next user message) in a beta pattern.